YAML, Go, Python, React and Vue each have a role when Claude builds an app for the CrowdStrike Falcon platform. YAML is the format for Falcon Fusion SOAR workflows, Go or Python is the choice for serverless functions, and React or Vue is used for UI pages made with the Falcon Shoelace design system. Claude does this work through the CrowdStrike Falcon Foundry plugin.